An outreach email should begin with why it was sent: the permit filing, the mutual customer, the thing that happened. Eight stock lines are ruled out because they sound generated whatever comes next: "Quick question for you," "I'll keep this brief," "I know you're busy, so," "I've been following your work," "I came across your company and," "I wanted to reach out," "I hope you're doing well," and "I hope this email finds you well." This banned-openers list is part of the Slop Test, which the outreach-composer skill in Anthropic's small-business plugin gives Claude.